**Q: One of my responses included a `container`. Is the resumption token alone enough to continue the turn?**

It isn't. In Resumable Messages, the beta feature of the Claude API enabled with the `resumption-2026-10-08` header, the resumption token is what continues a paused turn, but a turn in which a response returned a `container` needs one more value. The resuming request has to carry the container ID as well as the token in `resumption.token`. The complete blocks still go in the `assistant` message at the end of `messages`.

If you plan to resume later, save the latest `container` ID together with the request, the complete blocks and the last token. That token expires after 24 hours.